**Q: My agent on one of Claude's latest models kicked off several bash commands at the same moment and the machine slowed down. Is that a bug?**

No, it's expected. Claude's latest models run independent tool calls in parallel without being asked. You'll typically see it in three places: several speculative searches launched together during research, multiple files read at once so context builds faster, and bash commands run side by side. The bash case is the one you hit, since parallel commands can even bottleneck system performance. The behavior is steerable through your prompt, so if your machine can't keep up, you can tell Claude to execute operations sequentially.